The code compiled with a single handler, so the author of a Java parking-permit assistant assumed that other kinds of values would be skipped quietly. Then an undocumented field in a Claude API response held a list, and the job stopped with an exception.

```java
String text = jsonValue.accept(new JsonValue.Visitor<>() {
    @Override
    public String visitNull() {
        return "empty";
    }
});
```

This is a `JsonValue.Visitor` from the Anthropic Java SDK, an object whose methods handle the different JSON types of a `JsonValue`. Implementing only some of them is allowed, because the default implementation of every other method delegates to `visitDefault`. By default, though, `visitDefault` throws. Here the list reached the unimplemented `visitArray`, which passed it along.

The repair is to override `visitDefault` in the visitor, so that the remaining types get a fallback result and no exception.